A customer who holds their own bucket under Enterprise Frontier Safeguards on Claude Platform may also create an encryption key, which the company serving them registers with Anthropic. If that registration happened, the company names the key while creating the customer's linked workspace through the Admin API; with no registered key, there is nothing to set. The field that carries it is `external_key_id`, written `ExternalKeyID` in Go and C#, `externalKeyID` in PHP, and `externalKeyId` in Java.